**Your egress rules don't reach a hosted browser**

Outbound network rules that you wrote for your own infrastructure have no effect on a browser run by a hosted browser service. Egress and host isolation are in the provider's hands, so learn which addresses that browser's network is able to reach. One control over its requests remains yours when Claude works through the browser toolset (beta, Python and TypeScript SDKs): the request hook in the driver that operates the browser.